Writing your own code for each browser action Claude requests is optional. It remains possible, and it means handling member tool calls like `left_click` and `screenshot` from the browser use tool yourself. Developers who prefer an existing base can begin with a partner's integration. Those working in Python or TypeScript have a starting point in the SDK for their language: the browser toolset class, which is in beta.